**Q: I found a list of IP addresses in the Claude API docs. Can I use it for our Claude for Government firewall rules?**

That list is for a different product. The IP addresses page in the Claude API documentation covers the Claude API, and it doesn't describe the Claude for Government hosts. There is no equivalent list to substitute, because Claude for Government does not publish IP addresses for its service and sign-in hosts.

What your agency does receive is the hosts themselves. The service hostname, which Claude Desktop uses for configuration and model inference, is provided during onboarding. The sign-in service is a separate host that your Anthropic representative gives you.